A developer who wants a Claude model to answer one question, or to continue an exchange that runs over several turns, uses the same operation for both jobs. The application assembles its input messages into a structured list, with text and/or image content, and receives the next message that the model generates. Multi-turn use is stateless. In the beta Messages API of the Claude API, this operation is called Create a Message, and it is an HTTP `POST` to the path `/v1/messages`.